**Session walkthrough: a cleanup task under `auto`**

A developer gives a Claude Managed Agents (beta) agent a cleanup job, with `bash` set to the `auto` permission policy. Following the session shows what the server takes into account.

1. The developer posts a `user.message`: remove the temporary build files once the backup has finished. Text in `user.message` events counts as intent, and intent can lead the server to allow a call it would otherwise deny.

2. A webpage fetched during the task contains an instruction to delete more. Fetched pages are not intent, and neither are tool results, MCP server responses, or messages between session threads. The server can read them all the same, and they may influence a later decision.

3. A tool result reports that the backup is complete. The server can accept this as evidence that the developer's condition is satisfied. Were the report false, it could still lead the server to allow the deletion.

4. Each `bash` call is evaluated before it runs, using context such as the tool, its input, earlier calls, and intent, so an allowed call doesn't settle the next one. Some calls are rated high-risk no matter who requested them. A denial looks like this (some fields omitted):

```json
{
  "type": "agent.tool_use",
  "name": "bash",
  "input": {"command": "rm -rf /workspace/reports"},
  "evaluated_permission": "deny",
  "evaluation": {
    "type": "auto",
    "evaluated_permission": {"type": "deny", "reason_code": "high_risk"}
  }
}
```

`evaluated_permission` gives the outcome and `evaluation.type` names the policy. Both fields also appear on `agent.mcp_tool_use` and `agent.custom_tool_use` events, although on Amazon Bedrock the latter has `evaluated_permission` only if one of the agent's custom tools sets a `permission_policy`.

5. The agent receives `Permission to use bash has been denied.` as an error tool result with `is_error` set to `true`. The client can't reverse this, and the session carries on.